An electronics hobbyist asks a circuit helper to work out a resistor network, says "thanks, one sec," gets a brief reply that contains no reasoning, and then asks a follow-up. The developer had configured the Claude API to hold reasoning for two turns and is surprised that the resistor reasoning was cleared.

The edit in use is thinking block clearing, from the context editing beta (header `context-management-2025-06-27`):

```python
{"type": "clear_thinking_20251015", "keep": {"type": "thinking_turns", "value": 2}}
```

The `value` counts assistant turns, not only the turns that contain thinking blocks. The turn in progress counts toward N, and so does any turn with no thinking in it. In this chat, the answer to the follow-up takes one slot and the brief reply takes the other, which leaves the resistor turn outside the window. A `value` of 3 would have reached it, and `"keep": "all"` keeps every thinking block.